**Status codes other than `402` at a gateway spend limit**

The codes `429`, `401`, `403` and `400` are poor substitutes for `402` when an LLM gateway blocks a Claude Desktop user at a spend limit. Users can get a general error or a card about a different problem, and the card in the Code tab can hide or drop the gateway's message. For `401` or `403`, Code shows a card about credentials, sign-in, or permissions. For `400` it shows **Invalid request**, except that version 20.24353.0 or later shows **Spend limit reached** when the error `type` is `budget_exceeded` and the message says "budget exceeded".